Priya has just taken over as platform administrator at a logistics company. She wants a script that shows every separate working area her organization has set up on the Claude platform, and that can add a new one when a team asks.

The Workspaces API, documented at platform.claude.com, covers both jobs with a single path. The HTTP method decides what happens:

```
GET  /v1/organizations/workspaces
POST /v1/organizations/workspaces
```

A GET request is the List Workspaces operation, which returns the organization's workspaces. A POST request to the same path is Create Workspace, which makes a new one. Neither path contains a workspace ID, because both operations act on the organization's collection of workspaces. Priya's script can call GET for its inventory and POST whenever a team needs a workspace of its own.